**My long-running search agent compacts often. I figured the default behavior was enough, so is there anything worth changing in the compaction prompt?**

Yes: restate the original question in it. The Claude Cookbook's agentic search harness for the Messages API uses server-side compaction to sustain long runs, and it trims the pre-compaction history from the messages afterward. Putting the user's question into the compaction prompt is how the agent survives that step. The cookbook identifies this as the single biggest lever at high compaction frequency, so it deserves attention first when your agent compacts many times per task. It is one of the configuration choices that let the harness reproduce Claude's published DeepSearchQA score.